**Q: I often pull a second folder into my Claude Code session and then forget that I did. Can the custom bar at the bottom remind me which extra folders are attached?**

Yes. That bar is the status line, and the script behind it receives JSON session data on stdin. The field you want is `workspace.added_dirs`, which lists the additional directories added with the `/add-dir` command or the `--add-dir` flag.

When you haven't added any directories, the field is still present and holds an empty array:

```json
{
  "workspace": {
    "added_dirs": []
  }
}
```

So the check in your script is whether the array has entries. Print the directory names when it does, and skip that segment when the array is empty.